**Limits and validation of `initial_events`**

The `initial_events` array, which seeds a new Claude Managed Agents session through `sessions.create`, holds up to 50 events. Two event types are accepted: `user.message` and `user.define_outcome`. The events are processed in the order they appear in the array. Validation covers the array as a whole, so one failing event means that no session is created. The parameter uses the `managed-agents-2026-04-01` beta header and, in the Python SDK, requires `anthropic>=0.118.0`.